Being shut out of the Claude API can mean several things, and each has its own code. A caller with a missing or invalid API key gets 401 `authentication_error`. A caller whose credential is not allowed to perform the operation gets 403 `permission_error`. A caller who names an unknown endpoint, a model that cannot be found, or a model unavailable to their organization gets 404 `not_found_error`. Retrying is not appropriate for any of the three.